Henrik is cleaning up a shell profile he has copied from laptop to laptop. One old line was meant to keep Claude Code's fast mode on Claude Opus 4.6, and he wonders whether deleting it will change which model he gets.

The line sets `CLAUDE_CODE_OPUS_4_6_FAST_MODE_OVERRIDE`, and it is safe to delete. This environment variable was removed in Claude Code v2.1.160 and is now a no-op, meaning that Claude Code does nothing with it. It previously pinned fast mode to Claude Opus 4.6 instead of the current default. Claude Opus 4.6 no longer supports fast mode, so keeping the variable cannot bring that pairing back.

Henrik removes the `export` line from `~/.zshrc`. A teammate who put the same variable under the `env` key of `~/.claude/settings.json` can drop that entry as well.